# Design Note: Building an Interactive Connector for Claude with MCP Apps

**Context.** A team that already has a Claude connector wants it to render a live interface in the conversation in place of text-only replies. Claude calls this an interactive connector. It is powered by MCP Apps, the open-source extension to the Model Context Protocol (MCP), and it must meet additional design, security and testing requirements.

**Runtime constraints.** The design has to fit the environment in which Claude shows in-chat views:

- Views run in sandboxed iframes with strict Content Security Policies.
- All communication between the interface and Claude goes through auditable JSON-RPC messaging.
- The server must predeclare which external domains it needs, so the team should list those domains before building the interface.
- The host can review HTML content before rendering it.

**Scope decisions.** The developer chooses which views and actions a connector supports, which is why the experience varies from one connector to another. One option is opening the tool's site in Claude, where users make changes themselves or ask Claude to make them. Full-site views are rolling out on the web and in Claude Desktop to accounts with the new Claude experience and aren't on Claude Mobile yet, so not every user will see one.

**Excluded feature.** A checkout button is out of scope, because purchases through a connector's in-chat views aren't supported.

**Ownership.** A third-party interactive connector is provided by the connector's developer, and that developer is responsible for the content it shows.